Before launching a forum for motorcycle mechanics, its developer tightens the header that tells browsers what a page may load and where forms may go, the Content Security Policy (CSP). The login page has a Claude button from Claude Platform OAuth, a Beta Service that can change and might not suit production, and the developer wants to know which entries it needs.

Three points apply:

- **Logo:** The button element holds the logo itself, so the policy needs no Anthropic host for it.
- **Styles:** If the policy doesn't allow inline styles, the rules from the button's `<style>` block move into the site's style sheet.
- **Forms:** If the button is a `<button type="submit" class="claude-button">` inside a form and the policy has a `form-action` directive, that directive must include `https://auth.claude.com`, because the forum's route redirects there.